Organization resources in the Anthropic Terraform provider (beta) leave several kinds of detail in state, Terraform's plain-text record of your configuration. State covers how your workspaces and service accounts are laid out, your federation issuers and rules, and the identifiers of your encryption keys. For OpenTelemetry destinations, it includes the endpoint URLs and the header names. None of this organization data is a secret, yet it shows which people and which service accounts can act in your organization.